A finished Go routine for going through an Anthropic organization's entire membership creates an auto-pager, loops over it, and then tests for an error. The Go SDK supplies the pager through the Claude Admin API method `ListAutoPaging`, which fetches further pages as the loop proceeds. The last line below is part of the pattern and should stay.

```go
users := client.Beta.Organization.Users.ListAutoPaging(ctx, anthropic.BetaOrganizationUserListParams{Limit: anthropic.Int(10)})
for users.Next() {
	user := users.Current() // ...
}
if err := users.Err(); err != nil { /* handle */ }
```